To flag unexpected sign-ins, a pet-supply retailer wrote one filter for every Anthropic caller of the bucket behind its Claude-based shopping helper. The filter matches `anthropic-storage-broker-*`, so it would mark legitimate review sessions as strangers.

Enterprise Frontier Safeguards (EFS) uses two caller patterns here. In the setup for a customer-held Amazon S3 bucket, the transcripts role trusts roles named `anthropic-storage-broker-*`, whereas the review role trusts `anthropic-review-broker-*`. The review role's ARN conditions are:

```yaml
ArnLike: {"aws:PrincipalArn": "arn:aws:iam::804820989669:role/anthropic-review-broker-*"}
ArnNotLike: {"aws:PrincipalArn": "arn:aws:iam::804820989669:role/*/*"}
```

Three requirements are common to both roles. The caller belongs to AWS account `804820989669`, its `aws:PrincipalOrgID` equals Anthropic's AWS organization, and it has no path, because `ArnNotLike` rejects `role/*/*`. The review-only copy shows `o-xxxxxxxxxx` as a stand-in for the organization ID, so the filter should not use that string.